A paralegal returns to a timeline she drafted last month and wonders whether the assistant will start from nothing. The `/chronology` skill, part of the litigation-legal plugin in Anthropic's claude-for-legal GitHub repository, tells Claude to load three things in both of its modes: the plugin configuration CLAUDE.md, any earlier `chronology.md` for the matter, and whatever files or paths she supplies during the session.

Specific headings in CLAUDE.md serve specific purposes. `## Outputs` supplies the work-product header, and `## Decision posture` supplies the rule for flagging privilege. In-house counsel's document sources come from `## Landscape`. For a firm associate, `## Case theory` and `## Document review` give the review platform and the custodians. If her earlier chronology exists, it is part of the context that Claude reads.